Noor writes firmware late into the night and finds a few of Claude Code's colors hard to read. She doesn't want to rebuild a whole palette, only adjust a handful of shades.

A custom color theme does exactly this. Claude Code treats every `.json` file in `~/.claude/themes/` as one theme with two parts: `base`, which names a built-in preset to start from, and `overrides`, a map of the color tokens she wants to change.

Noor can run `/theme` in a session to create the file, or write the JSON by hand. Themes in that folder are listed in `/theme`, read at session start, and hot-reloaded when the files change, so she can edit colors while Claude Code is running. Once she selects her theme, Claude Code stores `custom:<slug>` as her theme preference.